**Q: I'm new to single-cell work and just installed Anthropic's bio-research plugin. Is there any written guidance in it on how to do quality control?**

Yes. The bio-research plugin, which lives in Anthropic's knowledge-work-plugins GitHub repository, has a skill called single-cell-rna-qc, and that skill includes a reference document named `scverse_qc_guidelines.md`. The document sets out quality control (QC) best practices for single-cell RNA-seq data, following the recommendations of the scverse ecosystem. It explains the per-cell metrics (count depth, genes detected, and mitochondrial, ribosomal and hemoglobin content), gives the rationale for filtering by Median Absolute Deviation (MAD), and describes how to read QC plots. Its path in the repository is `bio-research/skills/single-cell-rna-qc/references/scverse_qc_guidelines.md`.